**Practice problems: federating Idira SWA identities to the Claude API**

In each problem, a workload holds a JWT-SVID (a short-lived token carrying its SPIFFE ID) from Idira Secure Workload Access (SWA) and exchanges it for an Anthropic access token through Workload Identity Federation.

**Problem 1.** A pod's exchange fails with `jwt_kid_not_in_jwks`. A teammate wants to begin with key rotation. What should be checked first?

*Answer.* The issuer behind the federation rule. It has to carry the SWA issuer URL, and the mistake to rule out is the Kubernetes cluster's URL in its place. Key rotation and caching become the topic once the URL is known to be right.

**Problem 2.** The pod name appears in the middle of the SPIFFE ID, with more segments after it. A draft rule cuts `subject_prefix` at the pod name, ends it with `*`, and adds nothing else. Is the draft complete?

*Answer.* No. The position of the `*` is correct, but such a prefix grants access to any workload whose ID starts the same way. The rule also needs a `condition` that checks the rest of the ID.

**Problem 3.** An unauthenticated request for the trust domain's OpenID Connect discovery document fails from outside the company network, because the issuer isn't public. Can the federation issuer use `discovery` mode?

*Answer.* It can't, since `discovery` mode depends on a public issuer. Anthropic still needs the public keys, so they are provided through one of the other JWKS source modes.